**I've been avoiding installing skills and MCP servers in Claude Code because I figured everything gets dumped into context at startup. True?**

Only a small part loads up front. For skills (markdown files of instructions or knowledge), Claude Code by default loads the descriptions at session start. Those descriptions are present on every request, which is a low cost, and a skill's full content loads only when the skill is used.

MCP servers, which connect Claude to external tools and services, work similarly. Tool names load at session start, and the full tool schemas load on demand. Their context cost stays low until a tool is actually used.